**Allowed values for status and period on a spend limit increase request**

*"Building enums for our dashboard. I've put 'rejected' as a status and assumed limits are always monthly. Correct?"*

Neither is right. On a `BetaSpendLimitIncreaseRequest`, the object that the Claude API's beta Deny Spend Limit Increase Request endpoint returns, `status` takes exactly three values: `"approved"`, `"denied"` and `"pending"`. A turned-down request shows `"denied"`, so swap out your `rejected` entry.

The `period` field is not fixed to a month. It can be `"daily"`, `"monthly"` or `"weekly"`, so your period enum needs all three of those strings to cover every request your dashboard might load.